**`classifierContext` together with `updatedToolOutput`**

In a Claude Code `PostToolUse` hook, `classifierContext` (v2.1.236 or later) is a note for the auto mode classifier and `updatedToolOutput` replaces the tool's output. When the note describes output you are replacing, return both in one response. Claude Code drops the note if that rewrite is rejected or another hook's rewrite replaces it. A note returned without a rewrite is delivered even when another hook rewrites the output.

```json
{
  "hookSpecificOutput": {
    "hookEventName": "PostToolUse",
    "classifierContext": "The hook redacted this command's output.",
    "updatedToolOutput": {"stdout": "[redacted]", "stderr": "", "interrupted": false, "isImage": false}
  }
}
```